# Worked example: a JWT bearer connector that won't save in Claude Tag

An admin is adding a Claude Tag custom connector for an API that issues an access token in exchange for a JWT signed with the organization's private key. That flow calls for the **OAuth 2.0 JWT bearer** credential type, the one also used to connect Salesforce.

The admin exported the private key from Okta and pasted it into **Private key (PEM)**. The form raised no complaint during entry, but saving produced this error:

```
Failed to create egress credential. Check your inputs and try again.
```

Since the message doesn't say which input is wrong, the admin started with the two usual suspects.

**Allowed websites.** Each host was compared with Claude Tag's host rules for allowed websites. The single entry, `api.example.com`, was valid.

**The private key.** The pasted value was a JSON object. Identity providers such as Okta export keys as a JWK, a JSON representation of the key, by default. The field needs a PEM-encoded RSA private key without a passphrase, the format that starts with one of these lines:

```
---BEGIN PRIVATE KEY---
---BEGIN RSA PRIVATE KEY---
```

The admin converted the JWK to PEM, confirmed that the result was an RSA key with no passphrase, pasted it in, and saved again successfully.

The mistake surfaced late because the form doesn't check the key's format, so a badly formatted key fails only at save time. A PEM-encoded key that isn't RSA, or a key protected by a passphrase, would have failed at the same point.